A team that wants `@Claude` to answer questions in its channels from material kept in Notion needs Claude to be able to search and read that workspace. In Claude Tag, this is done by connecting Notion. The grounding works channel by channel: it is available wherever the Notion connector is turned on, and it covers only the Notion pages or databases shared with Claude's integration.